# Questions and Answers: Is Routing with Claude Worth the Effort?

**What happens to a request in a routing workflow?**
It is categorized first and processed second. Take a video script generator that receives the topic "Python functions". The application asks Claude which category the topic belongs to, and the likely answer is "Educational". The server then sends Claude the prompt written for educational videos, with Python functions as the topic, and Claude produces the script.

**That sounds like more work than writing one good prompt. Is it?**
Yes. Routing means building multiple specialized pipelines, and that complexity lands at the start of the project. The return is significantly better results than a single generic approach gives when it has to cover everything.

**When does that trade make sense?**
Routing suits an application whose requests come in distinctly different types, where those types need different processing. It also assumes that quality matters more to the project than simplicity.

**How many categories should there be?**
The pattern works best with 3-10 categories that are meaningful and clearly defined. A script generator with six video genres falls inside that range.

**What if the categories are hard to define?**
Being able to define them clearly is one of the conditions for routing to work at its best. In the "Python functions" example, the label "Educational" is useful because it points to one specific prompt. An application whose requests cannot be sorted into such groups is a weaker candidate for the pattern.